Nadia runs an online tutoring company whose web app lets students join Zoom lessons from inside the site. Her problem is that she wants to recognise the same student from one lesson to the next, so that she can analyse attendance over time.

The partner-built Zoom plugin in Anthropic's knowledge-work-plugins GitHub repository has a Meeting SDK Web reference that answers this with tracking IDs. According to that reference, tracking IDs identify users across sessions. They let an application identify the users who join meetings from it, for analytics and tracking purposes.

Nadia's app supplies the value when the student joins, as a `trackingId` field among the join options:

```javascript
await client.join({
  sdkKey: SDK_KEY,
  signature: signature,
  meetingNumber: meetingNumber,
  userName: 'User Name',
  trackingId: 'your-tracking-id-here'
});
```

That call is the Component View form. Client View takes the same field in `ZoomMtg.join`.